**Public pages are allowed, so why won't Claude open our internal site?**

*We use the `{ "host": "*", "tools": ["WebFetch"] }` entry in Claude Desktop on third-party (3P). I figured `*` included our intranet.*

It doesn't. Under that `allowedEgressHosts` entry for public web pages (Claude Desktop 20.3155.0 or later), Web Fetch refuses a site if the app finds that its name leads to an address on your private network. To open such a site, also list its host by name.

Listing doesn't help in every case. Web Fetch in the Claude tab refuses private IP addresses, one-word names such as `wiki`, and names that end in `.internal`, `.local`, `.lan`, or `.intranet`, even if you list them.